280 characters for X, a recommended 500 for Facebook, and 2,200 for Instagram: these are the upper caption lengths used when Claude drafts social copy from an approved content brief. They exist so that each caption suits the channel where it will be posted. The numbers come from the copy-drafting stage (Stage 4) of canva-creator, a skill in the small-business plugin that Anthropic publishes on GitHub.